The bufo character pack, found in `characters/bufo` in Anthropic's claude-desktop-buddy repository, is made of fifteen GIFs and one manifest. The manifest maps the GIFs to the seven states of the desk pet, the ESP32 device that the repository offers as an example of hardware connected to Claude Cowork and Claude Code over BLE.